The tail of a workload, meaning its hardest tenth of tasks, is where Claude models should be compared, rather than on the median task. The tasks that a cheaper model fails decide the bill. Each such failure is paid for three ways: the tokens of the failed attempt are billed, the retry is billed, and the failure may cost something further downstream.